# How Claude Tag Connects to Asana

Claude Tag can be given an Asana connector, a saved connection that an admin configures once for the organization. In every channel where that connector is on, Claude can do two kinds of Asana work: file tasks and pull the status of a project.

Three design choices shape this connection.

**Claude has its own identity in Asana.** Claude does not borrow the credential of whoever mentioned it or of any other person. It authenticates with a credential that belongs to Claude, which the admin creates in Asana and supplies in the connect form.

**The connector talks to Asana's HTTP API.** People often confuse it with two other things. It is not an MCP server, and it is not the personal connector that a member might have on claude.ai.

**The credential is added outside the sandbox.** A component called the Agent Proxy injects the Asana credential at the network boundary, so the injection happens outside the sandbox rather than inside it.

The connector is meant to be paired with a second piece. The Asana plugin from Anthropic's plugin marketplace is what tells Claude how to call the API, so the two are set up together. The connector supplies the credential and the allowed host, and the plugin supplies the knowledge of how to make the calls.